Logging the output token count after a streamed reply does not require rebuilding the message from deltas by hand. A TypeScript program can print Claude's text as it arrives and afterwards ask the same stream object for the assembled message, which includes `usage.output_tokens`. The Claude TypeScript SDK method for this is `finalMessage()`. Here `client` is an `Anthropic` instance.

```typescript
const stream = client.messages.stream({
  model: "claude-opus-5-6",
  max_tokens: 64000,
  messages: [{ role: "user", content: "Write a haiku" }],
});
for await (const event of stream) {
  if (event.type === "content_block_delta" && event.delta.type === "text_delta") {
    process.stdout.write(event.delta.text);
  }
}
const finalMessage = await stream.finalMessage();
console.log(`Tokens used: ${finalMessage.usage.output_tokens}`);
```